Owen teaches a university software course and runs an automated step on his own course repository. He wants a cap on how many rounds of conversation the assistant goes through in a single run.

The Claude Code Base Action can limit the number of conversation turns. The limit is a Claude CLI flag, `--max-turns`, so it is added to the `claude_args` input, which passes arguments directly to the CLI. The README's example sets the limit with `--max-turns 5`, on its own line in a multi-line block next to the allowed tools:

```yaml
- name: Run Claude Code with limited turns
  uses: anthropics/claude-code-base-action@beta
  with:
    prompt: "Your prompt here"
    claude_args: |
      --allowedTools "Bash(git:*),Read,Glob,Grep"
      --max-turns 5
    anthropic_api_key: ${{ secrets.ANTHROPIC_API_KEY }}
```

Owen copies this step and replaces the prompt with his own task.